The `crm-autopilot` skill in Anthropic's Small Business plugin reads several HubSpot contact fields for lookup, each with its own use. During ambiguity resolution, when it is unclear which contact is meant, it displays `firstname`, `lastname` and `company` to the user. A different field, `hs_object_id`, does the linking work: the skill uses it to associate a contact with deals and with activities.